Viktor's team confined Claude's edits to the project, and now a subagent running with `isolation: worktree` can't save its changes. Edits to a sibling folder listed in the repository's settings fail too.

Under `permissions.blockWritesOutsideWorkingDirectories` (Claude Code v2.1.314 or later), Claude Code refuses writes to:

- a directory that `additionalDirectories` lists only in `.claude/settings.json`, or in `.claude/settings.local.json` unless git reports that file as untracked
- an `isolation: worktree` subagent's worktree located outside the working directories
- a directory that `autoMemoryDirectory` names in repository settings

Each case is solved by adding a working directory with `/add-dir`, `--add-dir`, or `additionalDirectories` in user or managed settings. Because `/add-dir` accepts only a directory that already exists, Viktor names the `.claude/worktrees` directory at the repository root to cover subagent worktrees.